# Design note: a shell helper for RBAC Group membership

**Goal.** Our team wants one bash function that prints who is in a given RBAC Group, using the Claude API.

**Endpoint.** The function wraps List RBAC Group Members, a beta organization endpoint reached with `GET /v1/organizations/rbac_groups/{rbac_group_id}/members`. Access to the RBAC Groups API is restricted to Claude Enterprise organizations, so the helper applies only to an organization of that kind.

**Implementation.**

```bash
list_group_members() {
  RBAC_GROUP_ID="$1"
  curl https://api.anthropic.com/v1/organizations/rbac_groups/$RBAC_GROUP_ID/members \
      -H 'anthropic-version: 2026-10-21' \
      -H "Authorization: Bearer $ANTHROPIC_API_KEY"
}
```

**Authentication.** The key comes from the environment variable `ANTHROPIC_API_KEY` and travels as a Bearer token in the `Authorization` header. The function takes only the group ID as an argument.

**Version header.** This endpoint treats `anthropic-version` as an optional string header. We include it and use `2026-10-21`, the value shown in the API reference's curl example.

**Telling IDs apart.** A member object carries both a group ID and a user ID, and callers might pass the wrong one. In a sample response the group ID is `rbac_group_012rppKaSVsmTo6NqRDXQXNF` and the user ID is `user_01WxYzAbCdEfGhJkMnPqRsTu`. The argument to `list_group_members` must be the group ID, the kind that begins with `rbac_group_` in that sample, and not the one that begins with `user_`. The same sample labels the member object with `"type": "rbac_group_member"`.

**Known limit.** As written, the helper makes a single request and prints one page of members. Fetching later pages is left for a second version.